For Glean's ranker to learn, it has to be told what a user or agent did with the results of a search. The report needs two things, and both are mandatory: the action, sent as the string `event` (values include `CLICK`, `VIEW`, `UPVOTE`, `DOWNVOTE`, `DISMISS` and `SEEN`), and the results it applies to, sent as `trackingTokens`, an array of strings holding each result's own token. According to the API reference of Anthropic's enterprise-search skill (claude-tag-plugins repository), this report goes to the Glean Client API endpoint `POST /rest/api/v1/feedback`.